A regional newspaper's counsel receives two complaints about one article, one from the mayor and one from a private shopkeeper. She needs to know whether both must prove the same thing. The defamation (libel / slander) template in the claim-chart skill of Anthropic's litigation-legal plugin rests on Restatement (Second) of Torts § 558 and the CACI 1700 series, from California's pattern jury instructions. It lists four baseline elements: a false statement of fact (not opinion), publication to a third party, fault, and damages, where per se categories may obviate special damages.

Fault is where the two complainants part ways. A private plaintiff on a matter of public concern shows negligence. A public figure or public official shows actual malice under *New York Times Co. v. Sullivan*, 376 U.S. 254 (1964). The jurisdiction's pattern instruction or statute still controls over this baseline.